**Is `extra_body={"temperature": ...}` future-proof?** It rescued our calls on the `anthropic` Python SDK 1.x, and I'd love to keep it when we eventually go to 2.x.

It won't carry over. `extra_body` merges extra fields into the request JSON, so it gets around the missing keyword in the SDK signature, but the API still has to accept the field. SDK 1.x sends API version `2023-06-01`, where `temperature`, `top_p` and `top_k` still exist and each model decides whether to honour them. SDK 2.x sends `2026-10-21`, and that version rejects all three on every model, including ones like Claude Sonnet 4.6 that accept them on `2023-06-01`.

Treat the workaround as valid only while your code sends `2023-06-01`, and plan to remove the setting before it moves to `2026-10-21`.